To change the settings of a deployment that already exists in Claude Managed Agents (a deployment binds an agent to its environment, credentials, initial events and optional schedule), send a POST request with the deployment's unique ID in the URL, as in `/v1/deployments/{deployment_id}`. The example call for this beta feature includes `anthropic-beta: managed-agents-2026-04-01` among its headers. What comes back is a `BetaManagedAgentsDeployment` object reflecting the change. In the Claude API this operation is called Update Deployment.